**Rolling out `{"type": "always_ask"}` with two reads**

`{"type": "always_ask"}` is added to an existing agent in Claude Managed Agents on Amazon Bedrock (beta) beginning with these steps:

1. Read the agent, then update it with the policy on the toolset and on each `configs` entry that shows another policy.
2. Read the agent again, and update any entry that still shows another policy.

Each update replaces `tools` (C#, Go: `Tools`). Include all that should remain, because omitting an entry that disables a tool can enable it. Coordinators and sessions need further steps.